A contractor building a headless meeting bot has moved to a different release of Zoom's Windows C++ kit, and he isn't sure which callback methods his listener classes now have to implement.

The zoom-meeting-sdk-windows skill in the partner-built Zoom plugin (Anthropic's knowledge-work-plugins repository) covers this case. Its documents describe Zoom Windows Meeting SDK v6.7.2.26830, and it notes that other versions may require different callback methods. For any other version, it advises searching the SDK headers directly:

```bash
grep "= 0" SDK/x64/h/*.h
```

The command scans the header files in `SDK/x64/h/` for lines containing `= 0`, which lets him verify the required methods for the version he actually has. The skill also says that all virtual methods must be implemented, including WIN32-conditional ones, so he checks his classes against that output instead of against a list written for v6.7.2.26830.